**`/help` in Claude Code**

`/help` shows what is actually available in the current Claude Code session. It is the command to run when in doubt about whether something can be used:

```
> /help
```

Availability can vary, since capabilities such as sandboxing, remote control, scheduled cloud jobs and voice are off by default and may be disabled by an organization's policy.